Setting up streamed tool use with Claude in Go, with tool calls run automatically, starts from two values: the tools as a `[]anthropic.BetaTool` and the request as a `BetaMessageNewParams`. The request goes inside `anthropic.BetaToolRunnerParams`, alongside `MaxIterations` (5 below). Passing the tools and that struct to `client.Beta.Messages.NewToolRunnerStreaming` yields the Anthropic Go SDK's streaming tool runner, a beta feature.

```go
runnerParams := anthropic.BetaToolRunnerParams{BetaMessageNewParams: params, MaxIterations: 5}
runner := client.Beta.Messages.NewToolRunnerStreaming(tools, runnerParams)
```